**Including tags set on chats and sessions in a report**

To have a usage or cost report include tags that members put on chats and sessions, change one word in the tag parameter. Where a project tag request to Claude Platform's Usage and Cost Analytics API says `claude_project`, write `claude_apps`. For example, the first filter below becomes the second:

```
tags[claude_project][cost_code][]=CC-4410
tags[claude_apps][cost_code][]=CC-4410
```

Grouping changes the same way, to `tags.claude_apps[<key>]` in `group_by[]`. This tag reporting is a beta feature that uses the header `analytics-usage-cost-2026-08-24`.